**Q: Our application control allows Windows programs by signature. For the Claude Science desktop app, isn't pinning the one exact certificate the right way to do it?**

A: The better rule allows the publisher. Claude Science for Windows is signed by Anthropic, PBC, and if your security software allows apps by their signature, you should allow the publisher, Anthropic, PBC, rather than one exact certificate. A renewed certificate has a new thumbprint, so a rule tied to a single thumbprint doesn't match versions signed with the renewed certificate. Versions through 0.1.60 and versions from 0.1.61, for example, have different SHA-1 thumbprints.

This applies to the old standalone desktop app, whose access ended December 16, 2026 (January 8, 2027 for Enterprise). Claude Science is now in Claude.